**Organization discovery**

Organization discovery is a way for people to join a Claude Team or Enterprise organization. Staff whose email address is on the organization's domain are prompted to join the organization when they sign up. It handles seats the same way invite links do: once the purchased seats are used up, each new joiner can add a paid seat automatically. Inviting by email under Organization settings > Members is the alternative for staying inside the purchased count.